Inside every tool of his library-catalogue server, Tomás has pasted the same few lines that look for a login token and raise an error when it is bad. He wants one place for that check.

The Model Context Protocol (MCP) Python SDK provides that place. A server validates bearer tokens through a subclass of `TokenVerifier` that implements one async method, `verify_token`. It returns an `AccessToken` when the token is valid. Returning `None` produces a `401` challenge to the client.

```python
from mcp.server.auth.provider import AccessToken, TokenVerifier

class JWTTokenVerifier(TokenVerifier):
    async def verify_token(self, token: str) -> AccessToken | None:
        ...  # AccessToken if valid, None if not
```

Tomás passes an instance to `MCPServer` as `token_verifier=JWTTokenVerifier()`, alongside the `auth` settings. His server only validates tokens; the authorization server is the party that issues them.